**`order=asc` with `after_id` and late-arriving rows**

Combining `order=asc` with the `after_id` cursor is the incremental sync pattern for `GET /v1/compliance/activities` in the Claude Compliance API, and it has a gap. Activities become queryable only after a short asynchronous ingestion delay, so a row can arrive with a timestamp that is already behind the cursor, and the sync skips it. Consumers needing at-least-once delivery should periodically query an overlapping window again using `created_at.gte`, then remove duplicates by each activity's `id`.

```
GET /v1/compliance/activities?order=asc&after_id=<last_id>
```